The brand-voice-enforcement skill in Tribe AI's Brand Voice plugin for Claude Cowork gives Claude a fixed sequence for finding brand guidelines, and Claude is to stop as soon as they turn up. The first check is whether guidelines were generated earlier in the session with `/brand-voice:generate-guidelines`. Next comes the local file `.claude/brand-voice-guidelines.md`. Asking the user is the last step. The skill ranks session-generated guidelines first because it treats them as the freshest and as reflecting the user's most recent intent.